Midway through a run, a grocery delivery app's route-planning agent stops getting data from its dispatch MCP server. The developer's monitoring watches only for `session.error` events and has caught nothing.

The agent reaches the server through a `wag` credential. That credential type belongs to workload authorization grants, a Claude Managed Agents beta offered by request, where the agent authenticates as itself and Anthropic obtains its tokens. How a failure is reported depends on when it occurs. A problem while connecting produces `session.error`. A problem during a tool call, whether Anthropic couldn't get a valid token or the MCP server rejected the token, shows up as an `agent.mcp_tool_result` event with `is_error` set.

The monitor therefore needs to check that flag on tool result events too. In the Java and PHP SDKs the field is named `isError`, and in C# and Go it is `IsError`.